**Q: What was Athena Intelligence looking for when it picked a model?**

Brendon Geils, founder and CEO of Athena Intelligence, listed four requirements in Anthropic's case study on the company: "We needed a model that could reason through ambiguity, follow complex instructions, maintain quality across long workflows, and explain its reasoning within strict compliance frameworks." His conclusion was that "Claude was the best fit." The requirements reflect Athena's customer base, which includes law firms, financial services organizations, healthcare systems and government agencies. The case study notes that regulated industries demand accuracy, transparency and auditability at every step.